Cleanup in Anthropic's example Python async tool loop for the Claude Messages API lives in a `finally` block, which runs on every exit, including after a failed request or an error during a wait. It adds unsent final results to `messages`, stops the work behind each call still marked `running`, and ends those calls with `failed` results. It never has to answer a held wait call, meaning a call to the `wait` tool deliberately left unanswered. The loop stores a response only once all its calls have results, so a held one isn't in `messages`.